A developer at a travel-planning startup has one coordinating agent that hands flight research, hotel research and itinerary writing to three helper agents. One itinerary recommends a hotel in the wrong city, and she wants to see what the hotel researcher did on its own, apart from the others.

Claude Managed Agents (beta) already separates the work this way. In a multiagent session, meaning a session where several agents cooperate, each agent works in its own session thread, and session threads are where you examine a specific agent's activity. She should find the hotel researcher's thread and look there. If she later adds workflow runs to the session, those runs create session threads too. The Python SDK lists the threads of a session:

```python
for thread in client.beta.sessions.threads.list(session.id):
    print(thread.status)
```